A resale platform for used camera gear has buyers who want help choosing lenses inside the app, and sellers who want help running their shops. The developer assumed these were two unrelated projects.

Claude for commerce, an open-source blueprint for building commerce agents on Claude, covers both. Its shopping agent is the one customers use inside the business's app. Its merchant agent serves the people running the store, whether they are the company's own operations staff or, as here, sellers on its platform. Each agent comes with a working implementation on three runtimes: the Messages API, the Claude Agent SDK, and Claude Managed Agents.

The developer forks the blueprint and adapts it to the camera platform's systems. It is a reference implementation, so the team should not plan around it as a supported product or a hosted service.